**Pretty-printing Claude's JSON reply while debugging a Rust CLI**

*I'm tinkering with a little command-line tool. It sends a raw JSON schema to Claude through the Rust SDK, and for now I only want to look at the result in a readable layout. What's the shortest route?*

Call `parse_output()` on the response and annotate the variable as a `serde_json::Value`. With structured outputs, Claude's reply conforms to the schema you sent in `output_config`, and this one call turns that reply into a JSON value.

```rust
let response = client.messages().create(params).await?;

let contact: Value = response.parse_output()?;
println!("{contact:#}");
```

The `{contact:#}` format string prints the value as indented JSON, with one field per line. `Value` comes from `serde_json`, and the `?` passes any error up to the caller.